**If I POST a spend limit for the same Claude Enterprise user twice, do I end up with duplicates?**

No. `POST /v1/organizations/spend_limits` in the Spend Limits API (Claude Enterprise only) behaves as an upsert, and its key is the pair `(scope, period)`. The scope identifies the user; the period is the recurring window over which the limit applies, and `monthly` is the only one supported. When that user and period already have a limit, the new call overwrites it in place. After this Python SDK code runs, the member has one monthly override of `"75000"` ($750.00 USD):

```python
import anthropic

client = anthropic.Anthropic()
scope = {"type": "user", "user_id": "user_01AbCdEfGh"}

client.beta.organization.spend_limits.set(scope=scope, amount="50000")
client.beta.organization.spend_limits.set(scope=scope, amount="75000")
```

Both calls need an Enterprise Admin API key with `write:spend_limits`.